An in-flight background compaction request makes the conversation history append-only. Background compaction is the Claude API beta that has Claude summarize the history while new turns continue. From the moment the compaction request is sent until its response is handled, the application adds each new turn at the end of the history and leaves every message already there as it is. When a response with `stop_reason` `"compaction"` arrives, the messages that were sent are dropped from the front and the returned message takes their place.